**Writing Go against the Claude API. A teammate mentioned per-error exception classes in the SDK, but Go has no exceptions. What do I get?**

You get constants. On November 4, 2026, Anthropic added error codes to the SDK so that developers could handle one cause of an error without parsing the response body. Each API error carried the API's error code, message, and details. Every error code had its own exception class, and in the Go SDK it had a constant instead.

In Go, that lets you branch on the constant for the cause you care about, while teammates in other SDK languages catch the matching exception class. Error codes required updating to the latest version of the SDK, so upgrade first if you don't see them.